Oskar runs a build pipeline where a generator emits schemas in an older JSON Schema version than his project wants. Looking for precedent, he asks how the Model Context Protocol (MCP) project weighed the same problem.

SEP-1613, an MCP proposal created on 2025-10-06, faced it with the MCP specification's own schema, which referenced `draft-07` because its generator, `typescript-json-schema`, only supported that version. The proposal listed three options:

1. Update the schema generation script to patch the output to 2020-12 after generation, which the proposal's PR did.
2. Switch to a different schema generator that supports 2020-12.
3. Leave it as is, on the tentative reasoning that it did not actually conflict with the specification.

The author, Ola Hungerford, preferred patching in the short term and switching generators as a follow-up. This was a personal preference, stated under the proposal's open questions.